All tests pass for an ice rink's session-booking assistant, since each one asserts only that the status code is 200. Staff still notice occasional chats in which the function lookup produced nothing usable.

For the Claude API's tool search tool, a 200 says that the request was processed, and a search can still have failed within it. Execution failures are reported in the response body, in a `tool_search_tool_result` block. With the regex variant, where Claude writes Python `re.search()` patterns, a malformed pattern looks like this:

```json
{
  "type": "tool_search_tool_result",
  "tool_use_id": "srvtoolu_01ABC123",
  "content": {
    "type": "tool_search_tool_result_error",
    "error_code": "invalid_tool_input",
    "error_message": "Invalid regular expression pattern: missing ) at position 1"
  }
}
```

The tests should walk the response's content blocks, find each `tool_search_tool_result`, and fail when its `content` has the type `tool_search_tool_result_error`, printing `error_code` and `error_message`.